**Ctrl+B and "Run in background" in Claude Code**

**Ctrl+B** in the terminal, and the **Run in background** control in VS Code, let you keep working while Claude is waiting for a subagent in Claude Code. A subagent is an assistant that handles a delegated task in its own context. The shortcut has one exception: when the `CLAUDE_CODE_DISABLE_BACKGROUND_TASKS` environment variable is set to `1`, Ctrl+B doesn't move anything to the background.